**From an empty `main` to a Claude reply on Bedrock in Rust**

One user message reaches Claude on Amazon Bedrock's `bedrock-runtime` endpoint from Rust in three steps: create a client, describe the request, and await the call. Each fallible step uses `?`, so `main` is async under `#[tokio::main]` and returns `anthropic::Result<()>`. The client comes from `bedrock::ClientBuilder::from_env()`, which gains a `.default_header` line for models numbered 4.6 or lower. `MessageCreateParams` describes the request, and `client.messages().create` sends it.

```rust
use anthropic::{
    platforms::bedrock,
    types::messages::{MessageCreateParams, MessageParam},
};

#[tokio::main]
async fn main() -> anthropic::Result<()> {
    // 1. Client
    let client = bedrock::ClientBuilder::from_env()
        .region("us-west-2")
        .default_header("anthropic-version", "bedrock-2023-05-31")
        .build()?;

    // 2. Request
    let model = "us.anthropic.claude-opus-4-6-v1";
    let question = MessageParam::user("Hello, world");
    let params = MessageCreateParams::builder()
        .model(model)
        .max_tokens(256)
        .messages([question])
        .build();

    // 3. Call
    let message = client.messages().create(params).await?;
    Ok(())
}
```